Claude Platform gives Enterprise Frontier Safeguards (EFS, in beta) customers one obligation and one choice about customer-owned storage, meaning a bucket in their own cloud account. The obligation covers Sealed Safety Data, the prompts, responses, and model reasoning encrypted in Anthropic's format, which must go in that bucket. The choice covers Transcripts, which are readable copies of prompts and responses, and Safety Cases. Sending those two to the bucket is optional.